**Q: How reachable are quality and PLM systems for a Claude for Manufacturing custom connector?**

Quality systems are the more uniform group. The `custom-connector` skill's known-systems reference says QMS products (ETQ, MasterControl, Greenlight Guru and IQS) are mostly REST, and its registry of access tiers places ETQ and MasterControl at Tier 3. PLM access varies widely across Windchill, Teamcenter, Arena and Autodesk Vault, and Vault is on-prem. Windchill and Teamcenter are rated Tier 3 or 4 and described as heavy enterprise PLM. The registry's warning for those two is to scope the work tightly, or it becomes its own engagement.